**I treat `prompt.id` as a unique key for `user_prompt` events in Claude Code telemetry, and now my join returns duplicate rows. Is the ID being reused by mistake?**

No, `prompt.id` isn't unique per `user_prompt` event. In Claude Code's OpenTelemetry events, a `user_prompt` event with `delivery.mode` set to `mid_turn` records a prompt that Claude Code took from the queue during a turn, such as a message queued while Claude runs tool calls. That event carries the `prompt.id` of the turn already running, so several `user_prompt` events can share one value.

To stop the duplication, join only `user_prompt` events that have no `delivery.mode` attribute. The `delivery.mode` attribute requires Claude Code v2.1.324 or later.